**Code review: porting an Admin API audit script from Python to TypeScript**

A teammate is moving a script that uses the Claude Admin API, which manages an Anthropic organization, from the Python SDK to the TypeScript SDK. The submitted member loop reads:

```typescript
for await (const user of client.beta.organization.users.list({ limit: 10 })) {
  console.log(user.email);
}
```

**Member loop: approved.** TypeScript passes options as an object, `{ limit: 10 }`, and `for await` auto-pages, meaning it fetches later pages as the loop proceeds. The Python original called `client.beta.organization.users.list(limit=10)`, and its iterator likewise fetched extra pages by itself. There `limit` was the page size and never the total count.

**Sub-resource names: change requested.** The draft kept Python's snake_case accessors, such as `api_keys`, under `client.beta.organization`. The TypeScript SDK uses camelCase for these:

| Python | TypeScript |
| --- | --- |
| `api_keys` | `apiKeys` |
| `rate_limits` | `rateLimits` |
| `service_accounts` | `serviceAccounts` |
| `external_keys` | `externalKeys` |

**Rate-limit report: change requested.** The draft made one request for the organization's rate limits and treated the response as the full report. The Admin API's rate-limit lists, both the organization-level one and the workspace-level one (`workspaces.rate_limits` in Python spelling), support pagination. Iterate over the `rateLimits` list with `for await`, just as the member loop does, and page the workspace list the same way.